**What the Sanity connector is used for**

The Sanity connector for Claude supports four kinds of everyday work on existing content, according to its Claude marketplace listing. Users can run content audits, update documents, coordinate releases, and find anything across their Sanity projects. These uses fall under the connector's broader stated purpose, which is creating, querying and managing structured content in Sanity directly from Claude.